**Choosing between a snapshot, a schedule and a follow-up**

A project lead might need a single summary of where things stand, a digest that arrives every day, or persistent attention on a review until someone approves it. These three needs correspond to a one-time status digest, a scheduled daily digest, and a follow-up that continues until the approval arrives. Claude Tag delivers each of them from a Slack project channel, and the prompt posted to `@Claude` determines which output is produced.